When a Claude Code plugin that uses a `command` source has a changed install command, updating it normally brings up a prompt to accept that command. To accept it with no prompt, add `--yes` (or `-y`) to `claude plugin update`, for example `claude plugin update formatter@my-marketplace --yes`. A run whose stdin or stdout isn't a TTY, meaning not an interactive terminal, must include this flag. The exception is a run that passes `--accept-command`, which is an alternative to `-y` and can't be combined with it.